**Getting a Notion database's schema**

Starting from a database ID, reading the schema under Notion API version 2025-09-03 takes two calls, since schema and rows belong to the data sources that a database contains. The first call fetches the container, and its `data_sources[].id` supplies the ID for the second:

```
GET /databases/{id}
GET /data_sources/{id}
```

The container response lists `title`, `description`, `parent`, `is_inline` and `data_sources: [{id, name}]`. The schema arrives as `properties{}` in the second response, beside `title`, `description`, `database_parent` and a `parent` that is the database. This model is described in the notion plugin's notion-api reference in anthropics/claude-tag-plugins.